Flashcard decks keep vanishing in a language-learning app. On one turn Claude writes `verbs.txt`; on the next it asks to read the file back and the handler finds nothing. The developer's code creates a fresh temporary folder for every request and discards it afterwards, expecting the platform to remember what was written.

The Claude API is stateless, and the text editor tool (`text_editor_20250728`) is client-executed: Claude sends a `tool_use` request, the application carries it out on its own storage, and a `tool_result` goes back. Maintaining the filesystem between turns is the application's job. The fix is one project folder that lasts across the conversation's turns, with every file operation confined to it.

The bash tool (`bash_20250124`) puts the same duty on the developer for its shell session. The application keeps that session alive from turn to turn and resets it when Claude sends `{"restart": true}`.